**Q: Agents in my Managed Agents workflow run need today's date to judge deadlines. I assumed they'd know it. My agent doesn't have `bash`, so am I stuck?**

They don't know the date or time, but you aren't stuck. In a Claude Managed Agents dynamic workflow run (beta), the workflow that the agent writes can fetch the time and pass it along. Add this to the system prompt:

```text
Take the current time inside the workflow and give the date and time to every agent.
```

Today the workflow can read the clock, in UTC, so this works for an agent that has no `bash`. Keep in mind that this is current behavior, and the API doesn't promise it.